**Adding capability to a custom skill that already exists**

User needs can outgrow a custom skill for Claude, as when a ratio-analysis skill lacks benchmarks for the healthcare industry. The Claude Cookbook notebook "Building custom Skills for Claude", published October 15, 2025, works through exactly that case with its Financial Analyzer skill. The healthcare benchmarks are written into the skill's files first. The enhancement is then released under the same skill, not as a separate one, by creating a new version.